**How to find machines where the Claude Code policy helper is failing**

A policy helper is configured through `policyHelper` in an MDM policy or managed settings file, and its output can serve as Claude Code's managed settings. Claude Code v2.1.274 or later reports the helper's condition in the OpenTelemetry event `claude_code.managed_settings_resolved`.

1. Turn on event export, pointing the endpoint at your collector:

```bash
export CLAUDE_CODE_ENABLE_TELEMETRY=1
export OTEL_LOGS_EXPORTER=otlp
export OTEL_EXPORTER_OTLP_PROTOCOL=grpc
export OTEL_EXPORTER_OTLP_ENDPOINT=http://localhost:4317
```

2. Keep the events where `managed_settings.helper.entry` equals `"policyHelper"`. The attribute is absent when Claude Code selected no helper.

3. Read `managed_settings.helper.state`. The value `"ok"` means the helper's output serves as the managed settings. Eight values mean that the last run failed: `"bad_path"`, `"not_a_file"`, `"exit_nonzero"`, `"timed_out"`, `"oversize"`, `"parse_failed"`, `"envelope_invalid"`, and `"schema_rejected"`. The value `"none"` means that no helper is configured, or that the source configuring it isn't an MDM policy or managed settings file.

4. Check `managed_settings.helper.applied`, which reads `"output"` while the helper's own output is the managed settings and `"none"` when it isn't.

5. Use `managed_settings.helper.path` to see the configured `path`. It is exported whenever a helper was selected, with or without `OTEL_LOG_MANAGED_SETTINGS`.

6. Search for events with `managed_settings.trigger` set to `"refused"` and `error.type` set to `"helper_failed"`. These are sessions that Claude Code stopped because a helper run failed. An interactive session in an untrusted folder doesn't export this event.

Expect few mid-session events. Claude Code sends one with trigger `"change"` only when an attribute differs from the last event it sent. A changed setting value counts as such a difference even with `OTEL_LOG_MANAGED_SETTINGS` off.